Fatima runs an operations console where technicians can cancel Claude partway through a job. Her activity log should mark those runs as cancelled. So far she has tracked this only with a variable that she flips when the button is pressed.

The Python Agent SDK reports it in the result itself. When a turn is stopped with `ClaudeSDKClient.interrupt()`, the `ResultMessage` that ends the turn has `terminal_reason` set to `"aborted_streaming"` or `"aborted_tools"`. That message stays in the stream after the interrupt, so she can check it in the `receive_response()` loop that drains the interrupted task:

```python
from claude_agent_sdk import ClaudeSDKClient, ResultMessage


async def cancel_and_log(client: ClaudeSDKClient):
    await client.interrupt()
    async for message in client.receive_response():
        if isinstance(message, ResultMessage):
            if message.terminal_reason in ("aborted_streaming", "aborted_tools"):
                print(f"Cancelled: terminal_reason={message.terminal_reason!r}")
```

Her check covers both values, because an interrupted turn can carry either. The same loop also clears the way for reading the response to the next query.